**Reviewing the key for our project-tagging service. Does it see what a regular member sees, or more?**

More. An Enterprise Admin API key has a wider reach than a person does: it can read and set project tags on private projects as well. A project tag is a label such as `cost_code` set to `CC-4410` on a claude.ai project, managed through the Admin API (in beta for Claude Enterprise).

Plan for that reach before you build the service. What the key may do follows its scopes: `read:project_tags` covers `GET` requests and `write:project_tags` covers `POST` requests. Your primary owner creates the key in claude.ai, in the organization that holds the projects.